**Q: I'm the Primary Owner of a HIPAA-enabled Claude Enterprise org. If I apply the HIPAA configuration for Claude Code and Cowork, what do we lose, and can I roll it back if the team complains?**

You gain Business Associate Agreement (BAA) coverage for Claude Code (local mode), which is Claude Code in the terminal and in Claude Desktop's Code tab, and for Cowork (local mode), which is Cowork in Claude Desktop.

You lose cloud features such as Claude Code cloud sessions, Claude Code Remote Control, and Cowork in the cloud. Rolling back isn't an option: as Primary Owner, you can't remove the configuration after applying it. The configuration is currently available only to organizations that have an Anthropic account team.